A research software engineer maintains her lab's shared analysis scripts and has been asked to move the variant-calling commands to a newer release. She wants to know which release the lab's reference notes were written for and what to look at before changing anything.

The nextflow-development skill in Anthropic's Bio-Research plugin, in the GitHub repository anthropics/knowledge-work-plugins, includes a reference file for the nf-core/sarek variant-calling pipeline. That file is pinned to version 3.7.1, which appears in its full `nextflow run` commands as `-r 3.7.1`:

```bash
nextflow run nf-core/sarek -r 3.7.1 -profile test,docker --outdir test_sarek
```

Before upgrading, the file advises two steps. She should read the releases page at https://github.com/nf-core/sarek/releases for breaking changes, and then update the version number in the commands so that they match the new release.